Sizing the prompt-caching ceiling on the Claude API takes two inputs and one price. The inputs are the measured `uncached_input_tokens` and a profile of the application's code, which together isolate the would-be prefix: input that is shared and byte-stable across requests. The spend on that prefix is then recalculated at the cache-read rate. This rate is a fraction of the base input price and differs by model, so it has to be read from the Pricing page for the model in use.